Clemson University is one of the institutions where Praxis AI's Claude-powered digital twins, virtual teaching assistants for professors' students, have been used. Anthropic's case study on Praxis describes a Clemson bioinformatics professor who struggled to give timely feedback to his 125 students. After he implemented his digital twin, student engagement soared and average grades rose significantly, the case study reports.